No task or memory is to be added automatically: Claude must have the user's confirmation first. External source links are kept whenever they are available, and the deep scan started with `--comprehensive` is always interactive. Frequent runs are described as safe, since updates happen only when new information exists. These rules and that claim come from the `update` skill, which syncs tasks and refreshes memory for the productivity plugin in Anthropic's GitHub repository anthropics/knowledge-work-plugins.